Marisol built a small server that lets AI assistants reach her team's project tracker, a third-party service, on each user's behalf. A security-minded colleague asks whether someone could end up with access to the tracker that no user ever approved.

The risk her colleague describes is the confused deputy problem. The Model Context Protocol (MCP) authorization specification (2026-07-28) warns that attackers can exploit MCP servers acting as intermediaries to third-party APIs, which is the role Marisol's server plays. An authorization code is the value that gets redeemed for an access token, and attackers using stolen authorization codes can obtain access tokens without user consent. If her MCP proxy server uses a static client ID, it MUST obtain user consent for each dynamically registered client before forwarding to the third-party authorization server.